Timeouts on a Claude Code plugin's HTTP connection to a Model Context Protocol (MCP) server call for three checks: raise the timeout if needed, look at server performance, and optimize the tool implementations. Error codes each point somewhere specific. Server logs are the place to look for a 500, rate limiting is the fix for a 429, permissions need verifying on a 403, and authentication headers need checking on a 401. This guidance comes from the MCP server types reference in the plugin-dev toolkit.